**The GKE range from 1.36.3-gke.1767000 to just before 1.37.2-gke.1325000**

This range of Google Kubernetes Engine (GKE) versions, which includes 1.36.3-gke.1767000 and excludes 1.37.2-gke.1325000, serves both Agent Sandbox APIs, `v1alpha1` and `v1beta1`. Self-hosted Claude Managed Agents sandboxes that have not moved to `v1beta1` can still break on it. If your cluster or a sandbox chart install shows `v1alpha1`, hold automatic upgrades and move immediately. The maintenance exclusion that holds upgrades is `no_minor_upgrades` for a 1.36 patch in the range and `no_upgrades` for 1.37. GKE limits how long `no_upgrades` can last, and the move must finish before the exclusion ends.